**My hunch is that splitting responsibility for AI among departments gets messy as the program grows. Does Anthropic see it that way too?**

It does. In "Deploying AI from pilot to production," published September 14, 2026, Anthropic says that without a single owner responsible for AI costs and outcomes, three things become difficult as an AI program scales: measuring success, making tradeoffs, and maintaining accountability. The article raises this right after citing Accenture's September 2026 Tokenomics research, which found that 42% of organizations relied on shared IT and finance accountability with no such single owner in place.